A dog-walking marketplace routes all outbound traffic through an in-house gateway that stamps one default header on every Claude API call. The agent calls succeed. The calls that save what the agent should remember about each pet come back with status `400`.

The gateway appends `managed-agents-2026-04-01`, the beta header value for Claude Managed Agents, while the application adds `agent-memory-2026-07-22` for `/v1/memory_stores`. The request ends up with both:

```http
anthropic-beta: managed-agents-2026-04-01
anthropic-beta: agent-memory-2026-07-22
```

Endpoint-specific beta headers can't always be combined. On Claude API memory store endpoints, the memory value takes the place of the Managed Agents value, and a request carrying the pair is rejected. The gateway should skip its stamp for `/v1/memory_stores` and its sub-resources, leaving:

```http
anthropic-beta: agent-memory-2026-07-22
```

A Claude SDK chooses the correct header per endpoint, so its own calls don't produce this pair.